Zero-score triage sorts every zero-scoring baseline case in an eval of a Claude-powered app into one of two classes: harness error, where the eval machinery failed, or grader verdict, where the grader judged the output. The evidence comes from the per-case error field or the errors sidecar, wherever the runner records failures. Cases classed as harness errors are excluded from the scored denominator before round 1 of hill-climbing, the iterative edit-and-rerun loop.